The 20-image threshold in the Claude API is the point above which a stricter per-image dimension limit applies to a request. Every `image` block counts toward it, including images resent from earlier conversation turns and images nested inside `tool_result` content, such as screenshots returned to the computer use tool. Document blocks such as PDFs are counted as well on Amazon Bedrock and on Claude Models on Google Cloud (Google managed).